**For a design review, I need to label each claim in a Claude Managed Agents grant by origin. Which ones can my customer influence?**

Three of them. A workload authorization grant (beta, available by request) is the JWT that identifies an agent to your authorization server, and its claims have three origins:

| Origin | Claims |
| --- | --- |
| Anthropic | `iss`, `sub`, `iat`, `nbf`, `exp`, `jti`, `tenant`, `workspace`, `agent_id`, `platform` |
| The customer (the organization running the agents) | `nickname`, `scope`, `aud_tenant` |
| Your authorization server's metadata | `aud` |

Two cautions apply to the customer-set values. Don't use `nickname` for authorization. If you use `aud_tenant`, check that the account it names belongs to the customer that `iss` identifies.